Beatrix has a working pilot of Claude Desktop on 3P with Amazon Bedrock, but she does not want a long-lived key sitting in the managed profile pushed to every laptop. Her team can already write a small program that fetches a token when asked.

The `inferenceCredentialHelper` key is designed for cases where a long-lived key in the managed profile isn't acceptable. Beatrix sets it to an executable, and that executable prints an Amazon Bedrock bearer token to stdout at runtime. The app gets the token from the helper. If other Amazon Bedrock credentials are also configured, identity provider sign-in, in-app AWS sign-in and a named profile all take precedence over the helper, while the helper takes precedence over a plain bearer token.